Sending messages and counting tokens are the only things an attested Apple device is allowed to do with the credential Anthropic gives it. The credential is valid for a single workspace, the one that the app's Claude Console integration belongs to, and it stops working 1 hour after issue. These limits describe the access token obtained through App Attest, the method that the Claude for Foundation Models Swift package (beta) uses when `auth:` is `.appAttest`.